# Briefing for Attorneys Who Read dpa-review Memos

**Subject.** The dpa-review skill belongs to the Privacy Counsel Plugin (privacy-legal) in Anthropic's anthropics/claude-for-legal repository on GitHub. It measures a Data Processing Agreement (DPA) against your team's DPA playbook, identifying whether your organization is processor or controller and using the corresponding half. The plugin's README describes every output as a draft for attorney review and not a legal conclusion.

**Continuity with earlier reviews.** The skill has Claude look for previous DPA reviews of the same counterparty. Those reviews set expectations about what was acceptable, what was flagged and what was settled. The skill's stated concern is that a new review silently contradicting an old one erodes trust in the work product.

**Severity.** A rating from an upstream output, such as a `use-case-triage` result, carries forward as a floor. The rule is the cross-skill severity floor in the `## Shared guardrails` section of the plugin's CLAUDE.md. If the triage marked a processing activity 🔴, the memo may not show 🟢 without comment, and any lowering should come with a stated explanation.

**Nothing on file.** For a new counterparty or a new activity, the memo should say outright that no earlier work was found, in words such as "No prior triage or PIA on this counterparty in outputs folder" (a PIA is a privacy impact assessment). The line exists so that you know the check ran.

**Jurisdiction.** The review presumes the jurisdictional scope in your configuration. GDPR, state consumer privacy laws and sectoral law differ materially in their rules, response deadlines and lawful bases. Where the controller, processor or data subjects sit in a different jurisdiction, the skill cautions that the review may not apply as written.